On release days, Hannah copies a twelve-step checklist from the team wiki into her agent's prompt. Colleagues copy older versions of it, and the steps drift apart.

For a reusable workflow such as deploy, review, or release, the Claude Agent SDK offers user-invocable skills. Skills are markdown files that hold specialized knowledge and invocable workflows, and they load on demand. Hannah writes the checklist once as `.claude/skills/release/SKILL.md`, since skills must be created as filesystem artifacts. Two options configure them: `settingSources` discovers skills on the filesystem, and `skills` controls which ones the main agent can invoke. These TypeScript options for `query()` limit the main agent to her release skill:

```typescript
const options = {
  settingSources: ["project"],
  skills: ["release"]
};
```

When `skills` is omitted, discovered user and project skills are enabled. Any `tools` list that she passes needs `"Skill"` in it.